General ledger reconciliation involves finding breaks, meaning items where the general ledger and a subledger differ, then working out why they differ and getting the result approved. The Claude marketplace carries a plugin for this work, and its listing says that it "finds breaks, traces root cause, routes for sign-off." That plugin is GL Reconciler, found at claude.com/marketplace/plugins/gl-reconciler.